**Q: Java SDK, Claude API: exact header name for choosing a workspace, and where does it go?**

The header is `anthropic-workspace-id`, and its value is a workspace id, which has the form `wrkspc_...`. You set it while constructing the client, by calling `.putHeader(...)` on `AnthropicOkHttpClient.builder()`:

```java
import com.anthropic.client.AnthropicClient;
import com.anthropic.client.okhttp.AnthropicOkHttpClient;

AnthropicClient client = AnthropicOkHttpClient.builder()
    .fromEnv()
    .putHeader("anthropic-workspace-id", "wrkspc_...")
    .build();
```

The first argument is the header name and the second is your id. This setup applies when the API key is not scoped to a single workspace. The `.fromEnv()` call in the chain still resolves credentials from the environment as usual, so the header is the only thing you add to the Anthropic Java SDK's default client.